**A developer hit the block page and requested access to the Claude Console for Claude Models on Google Cloud (Anthropic managed). Do I still search by client ID and add it as a new app?**

No. For a requested app, go to **Security > Access and data control > API controls** in the Google Admin console, click **Apps pending review**, point to the Claude Console app, and click **Configure access**. There's a similar shortcut if the app is already listed under **Configured apps** after you click **Manage App Access**: point to it and click **Change access** instead of **Configure new app**. On both paths, you then make the same two choices as for a new app: **Scope**, which sets who is covered, and **Access to Google data**.